**Accumulated `partial_json`: two defects to expect**

`partial_json` is the text a client joins together from a streamed tool call's fragments to obtain the tool's input. When a Claude API tool sets `eager_input_streaming: true`, the server no longer buffers and validates that input, and the joined text can be defective in two ways. It can end in the middle of a parameter because the response reached its `max_tokens` limit. It can also be invalid JSON, exactly as the model emitted it. Client code has to be ready for both before it runs the tool.